**Deprecated: original Diffie-Hellman and DSA keys for commands in chats and tasks**

Original Diffie-Hellman (DH) and DSA keys were the subject of a deprecation in Claude Desktop v19.39161.1 (2026-12-17). It covered connections made by commands in chats and tasks to servers that support only the original DH or a DSA key. The notice warned that these connections could stop as early as January 4, 2027, and that `git` over SSH with Azure DevOps and AWS CodeCommit could stop then too. For those two services, the advice was to use `https://` URLs.